**Handover letter: what our Claude Managed Agents client sends to a running session**

Hi Tomasz,

You inherit the TypeScript client next week. It steers a session with two control events, and both go through `client.beta.sessions.events.send()`.

The first is the approval. When an `agent.tool_use`, `agent.mcp_tool_use` or `agent.custom_tool_use` event has `evaluated_permission === 'ask'`, the call is waiting for our decision. Inside `for await (const event of stream)` we answer like this:

```ts
await client.beta.sessions.events.send(session.id, {
  events: [{
    type: 'user.tool_confirmation',
    tool_use_id: event.id,
    result: (await approve(event)) ? 'allow' : 'deny',
  }],
})
```

You won't find `approve()` in the SDK, because it is ours. Asking a person is fine and so is applying a rule, but keep it denying whenever the run is unattended. The name `tool_use_id` tempts people to hunt for a `toolu_...` value. It wants `event.id`, which usually starts with `sevt_`.

Our inventory lookup is a custom tool, so its calls arrive as `agent.custom_tool_use`. Allowing one does not make it run. Execution remains our responsibility after the `'allow'`, so don't remove that code path.

The second control event is `{ type: 'user.interrupt' }`, sent in the same `events` array form. Expect a delay: the session works on until a safe boundary and goes idle there. Keep consuming the stream until it is really finished.

Two Managed Agents reference examples are worth reading on your first day. For the confirmation round-trip, open `tool-permissions.ts`. For stopping a run, open `interrupt.ts`, which fires its interrupt on seeing `span.model_request_start`, reads on until idle, and then checks the session with `sessions.retrieve()`.

Maren